Telling Claude Fable 5.2 about a changed environment halfway through a Claude API conversation, with system-prompt authority, takes no beta at all. Making an instruction expire after one turn does, and so does announcing that a tool has been added or withdrawn. The dividing line is the content of the appended `role: "system"` message: plain text is beta-free on this model, `clear_at` depends on `mid-conversation-system-clear-at-2026-08-21`, and `tool_addition` or `tool_removal` blocks depend on `mid-conversation-tool-changes-2026-07-01`.